**Can the Order Management for Etsy plugin tell me what sold best last month, or is it only for shipping?**

It does more than shipping. The plugin for Claude includes a skill named `month-summary`, which sums up Etsy orders for a month. The summary covers the number of orders, items, order value, top products, options and countries. Asking what sold best is one of the requests it is meant for. A seller would also use `month-summary` when they want an order report or want to compare two months, for example March against April.